**`DISABLE_TELEMETRY`, `DO_NOT_TRACK` and `CLAUDE_CODE_DISABLE_NONESSENTIAL_TRAFFIC`: effect on surveys**

`DISABLE_TELEMETRY`, `DO_NOT_TRACK` and `CLAUDE_CODE_DISABLE_NONESSENTIAL_TRAFFIC` are environment variables that each disable Claude Code's "How is Claude doing?" session quality surveys when set. Any one of the three is enough, even without the dedicated `CLAUDE_CODE_DISABLE_FEEDBACK_SURVEY` variable. There is one exception: the surveys are not disabled by these variables if `CLAUDE_CODE_ENABLE_FEEDBACK_SURVEY_FOR_OTEL` opts back in.